At a university research office, Tomás supports about forty staff who use Claude Desktop. The office has decided to have its model requests go through Google Cloud, using the option that Anthropic manages, and Tomás wants the exact setting to change.

The provider he wants is called Claude Models on Google Cloud (Anthropic managed). To select it, he sets `inferenceProvider` to `anthropicGoogleCloud`:

```
inferenceProvider: anthropicGoogleCloud
```

The setting applies when an organization runs Claude Desktop on third-party (3P), a setup that sends model inference through whichever provider the organization configures. The other value added alongside it, `anthropicAws`, selects Claude Platform on AWS instead, so Tomás takes care to use the Google Cloud one. Anthropic announced both on December 10, 2026, and they are available from Claude Desktop version 19.9903.0 onward.